**Q: Where did the model picker go? I'm in the middle of a Cowork task in Claude Desktop and it's not where it used to be.**

Look just below where you type. For third-party deployments, where Claude Desktop is deployed with a third-party provider, v18.35363.2 (2026-12-04) changed the message box in both Chat and Cowork. In an open chat or task, the model picker moved to a row under the message box.

Because you're in a Cowork task, that row holds more than the model picker: the folder picker and the permission picker were placed there too. The change was described for chats and tasks that are already open, which matches your situation.